**Where project, chat and session tags add up together**

An administrator has labeled claude.ai projects with `cost_code` values, and some chats and sessions carry tags as well. One view in claude.ai totals all three kinds for a Claude Enterprise organization. Choose `cost_code` as the tag key to group by, and usage and cost appear per value, for example one total for `CC-4410` and another for `CC-2075`. That view is the spend by project or tag page, listed under **Organization settings** at `https://claude.ai/admin-settings/usage/projects`. It's where labels set through the beta Admin API for project tags become visible as totals.